If none of the skills in a repository's `.claude/skills` directory reach a Claude Managed Agents (beta) agent, check the sandbox type and the tool settings. A self-hosted sandbox can't be given a GitHub repository resource at all, which leaves cloud sandboxes as the place where repository skill discovery runs. In a cloud sandbox, look at whether someone switched off a tool that starts out enabled in the agent toolset. Turning it off stops every repository skill from loading, and the tool in question is `read`.